Buffering in a model gateway can hold back a streamed reply in self-hosted Claude Managed Agents. It's the thing to change when only long replies fail and replies stream: turn off buffering in the gateway. Where buffering can't be turned off, turn off streaming instead, which needs the `gateway` provider with `inference.gateway.streaming` set to `false` and read timeouts raised to match `limits.model_call_timeout`.